**How to install the LSEG Financial Analytics Plugin and run two workflows**

The LSEG Financial Analytics Plugin is a partner-built plugin found at `plugins/partner-built/lseg` in Anthropic's anthropics/financial-services repository on GitHub. It uses LSEG financial data and analytics for bond pricing, yield curve analysis, FX carry trade evaluation, option valuation and macro dashboards.

**Step 1: Confirm the requirements.** Two things must be in place. You need access to the LSEG MCP Server with valid credentials, and you need LSEG data entitlements for the relevant product offerings.

**Step 2: Install the plugin.**

```
claude plugins add LSEG
```

**Step 3: Produce an equity snapshot.**

```
/research-equity
```

This slash command generates an equity research snapshot containing consensus estimates, fundamentals and price performance. A skill is the package of domain knowledge that backs a command, and the plugin's `equity-research` skill covers IBES consensus interpretation, fundamental analysis and valuation metrics.

**Step 4: Review a bond portfolio.**

```
/review-fi-portfolio
```

Here "fi" refers to fixed income. The command reviews a fixed income portfolio with pricing, cashflows and scenario analysis. The related knowledge sits in the `fixed-income-portfolio` skill, whose topics are portfolio analytics, key rate duration, cashflow analysis and scenario testing.

**Step 5: Check the results.** The repository makes you responsible for verifying outputs and says that none of its contents are investment, legal, tax or accounting advice.